Claude Haiku 5.5 became the selected model for people who had Claude Haiku 4.5 selected when Haiku 4.5 left the model selector on October 29, 2026. Claude made the switch for them. It applied to users on the Free, Pro, and Max plans in chat, Claude Cowork, and Claude Design.